**Exposing the assumptions behind a recommendation**

Any table that weights criteria and scores options, known as a decision model, depends on assumptions that could be wrong. After Claude builds one, stay in the same chat and request a short briefing that names those assumptions and the circumstances that would undermine them if true. Then decide for yourself, treating both outputs as input to a choice that remains yours. This briefing step comes from AI Fluency for Scientists (beta) on Claude Academy.